**Does ZDR eligibility imply every model has the feature?**

*I saw that Claude's mid-conversation system messages are eligible for zero data retention. I read that as "generally available across all models." Fair?*

Those are separate questions. Mid-conversation system messages, meaning system instructions added partway through a conversation, are eligible for zero data retention (ZDR), with restrictions applying to Covered Models. They are also eligible for HIPAA readiness. In the Messages API they are a request-shape capability: they flow through the standard inference path, and nothing is stored server-side after the response.

Model support is narrower. Only select models accept these messages, and the list differs by platform. On an unsupported model, migrate to a supported one or put your instructions in the top-level `system` field.